Dmitri's nightly job loads sales figures over a flaky connection. When a call drops, he can't tell whether resending it will run the work twice, and he would also prefer not to wait on long queries.

The Snowflake SQL API v2 submit endpoint, `POST /api/v2/statements`, accepts four query parameters, according to the snowflake-api reference in Anthropic's claude-tag-plugins repository:

- `requestId`: a UUID, for idempotency.
- `retry`: `true` dedupes against a prior `requestId`.
- `async`: `true` returns `202` immediately.
- `nullable`: defaults to `true`, so SQL NULLs come back as JSON `null`; `false` returns the string `"null"` instead.

Dmitri generates a UUID for each submission and sends it as `requestId`. After a dropped call he resends with the same `requestId` and `retry=true`. Adding `async=true` gives him an immediate `202`, and he leaves `nullable` at its default.